**Our Team plan's Organization settings menu suddenly looks different. Do I have to redo everyone's permissions now?**

No, there is nothing to redo. Claude is giving Organization settings a new menu on Team and Enterprise plans, and the redesign is about how you move between pages. Whatever settings your organization had configured stay as they were, and permissions carry over untouched. Links you saved to particular settings pages keep working too, so bookmarks don't need updating. What you do have to relearn is the layout: pages are now grouped into sections, and the search box sits at the top of the page.